**Our network blocks `api.anthropic.com`. Can our third-party Claude Desktop installs still get updates?**

Yes, with `updateViaUpdatesHost`. Claude Desktop v1.26832.0 (2026-08-06) added this setting for third-party (3P) deployments. Set it to `true`, and the app reads its update feed from `releases.claude.com`. That host serves only the desktop update check and carries no model API, so you can leave `api.anthropic.com` blocked. The default is `false`, so you have to turn it on.

One more host matters: installer downloads continue to come from `downloads.claude.ai`. Your network therefore needs to reach both `releases.claude.com` for the feed and `downloads.claude.ai` for the installers.